**Q: Concrete examples help me more than rules. What does a routed request look like in the Zoom plugin for Claude?**

The `zoom-general` skill, the routing layer of the partner-built Zoom plugin in Anthropic's knowledge-work-plugins repository, gives two examples of a request and the chain of skills it goes to:

- `Create a meeting, configure webhooks, and handle OAuth token refresh` routes to `zoom-rest-api -> zoom-oauth -> zoom-webhooks`.
- `Build a custom video UI for a Zoom meeting on web` routes to `zoom-meeting-sdk-web-component-view`.

In the first, the REST skill is primary and the OAuth and webhook skills follow as secondary skills. The second needs only a primary skill. For the full TypeScript implementation and the handoff contract, the skill points to `references/routing-implementation.md`.